**Q: Before I add Shopify Sales & CRO Skills - Automations.app to Claude: can it write cart-recovery automations, and will it try to steer me toward some paid product?**

On the first point, yes. The plugin drafts abandoned-cart automations and win-back automations, which target customers who have stopped buying. It also plans A/B tests, where two versions are compared, and those tests are designed to measure sales and profit.

On the second point, its Claude marketplace listing gives a disclosure worth knowing. It says: "Results may recommend a free signup for Poptin's own service or mention its paid plans." So some outputs may suggest signing up for Poptin's service at no cost, or may refer to the plans that Poptin charges for.